**One organization has no row in `data` from our tenant usage key, so I've been recording it as zero spend. Is that safe?**

Check the `organizations` list first. In Claude for Government, a tenant usage key (beta) reads usage and estimated cost across organizations through the Analytics API, but an excluded organization's usage never appears in `data`. For such an organization, a missing row doesn't mean zero.

Find its entry in the response's `organizations`. If `included` is `false`, the organization is excluded, and `excluded_because` names the setting responsible: `tenant_usage_keys_off` or `analytics_api_off`. Have your script mark those organizations as not reported instead of writing a zero.